Landing on an unexpected page while looking for HIPAA settings in the Claude Console doesn't mean you went the wrong way. When `platform.claude.com/data-controls/privacy` opens another page, stay there, because that page carries the card you need. If you don't see it and a dropdown menu sits at the top, pick **Organization**. What you are looking for is the **HIPAA compliance** card, which is visible to organization admins who hold the HIPAA management permission and starts HIPAA readiness setup for the Claude API organization.